**How-to: make a per-session worker stop cleanly in any SDK language**

A per-session container in a Claude Managed Agents (beta) self-hosted environment handles one work item that a host poller has already claimed. `EnvironmentWorker` registers no signal handlers, so the entrypoint has two jobs: call the single-item method, and convert SIGINT and SIGTERM into cancellation. A cancelled worker still uploads changed memory files, whereas a killed worker skips teardown.

**Python.** Run the call as a task, cancel it on either signal and suppress the resulting `CancelledError`.

```python
import asyncio, contextlib, signal
from anthropic import AsyncAnthropic
from anthropic.lib.environments import EnvironmentWorker


async def main() -> None:
    async with AsyncAnthropic() as client:
        task = asyncio.create_task(EnvironmentWorker(client, workdir="/workspace").handle_item())
        loop = asyncio.get_running_loop()
        for signum in (signal.SIGINT, signal.SIGTERM):
            loop.add_signal_handler(signum, task.cancel)
        with contextlib.suppress(asyncio.CancelledError):
            await task


asyncio.run(main())
```

`AsyncAnthropic()` is empty on purpose, since the worker authenticates with the work secret. `handle_item()` has no arguments because it reads the forwarded `ANTHROPIC_*` variables, including `ANTHROPIC_WORK_SECRET`.

**TypeScript.** Abort a controller from one-time process handlers.

```typescript
const controller = new AbortController();
process.once("SIGINT", () => controller.abort());
process.once("SIGTERM", () => controller.abort());
await new EnvironmentWorker({ client, workdir: "/workspace", signal: controller.signal }).handleItem();
```

**Go.** Build a context that the signals cancel, and pass it to `HandleItem`.

```go
ctx, stop := signal.NotifyContext(ctx, os.Interrupt, syscall.SIGTERM)
defer stop()
environments.NewEnvironmentWorker(client, environments.EnvironmentWorkerOptions{Workdir: "/workspace"}).HandleItem(ctx, environments.HandleItemOptions{})
```

In all three languages, end a container early with SIGTERM and allow at least 30 s before any hard kill.